Before rewriting anything, a cautious team lead named Owen wants quick proof of why his developers' Windows app never hears back from Zoom during sign-in.

The Zoom plugin's troubleshooting checklist for the Zoom Meeting SDK on Windows, in Anthropic's knowledge-work-plugins repository, offers a quick test for a missing Windows message loop. It is a minimal loop that runs until authentication completes, processes any waiting messages, and sleeps 100 milliseconds per pass:

```cpp
while (!g_authenticated) {
    MSG msg;
    while (PeekMessage(&msg, NULL, 0, 0, PM_REMOVE)) {
        TranslateMessage(&msg);
        DispatchMessage(&msg);
    }
    std::this_thread::sleep_for(std::chrono::milliseconds(100));
}
```

If the `onAuthenticationReturn()` callback suddenly fires once this code is in place, Owen has confirmed that the message loop was the problem.